When a screen share in a Zoom Video SDK session carries audio, a Windows application receives that sound through its own callback, apart from participant audio, and can treat it separately if it needs to. The data comes as an `AudioRawData` pointer. The Zoom plugin's Raw Audio Capture example identifies the callback, a member of `IZoomVideoSDKDelegate`, as `onSharedAudioRawDataReceived`:

```cpp
void onSharedAudioRawDataReceived(AudioRawData* data) override {
    // Audio from shared content
    // Separate from participant audio
}
```